**Can Claude Code server-managed settings hand out MCP servers, or only allow and deny them?**

They can provide servers too, as long as clients run Claude Code v2.1.259 or later. Add the `managedMcpServers` key to your server-managed settings, the configuration that Teams and Enterprise Owners edit on claude.ai, to supply remote MCP (Model Context Protocol) servers. Two limits matter. The key accepts `http` and `sse` servers only. It also doesn't take exclusive control the way a `managed-mcp.json` file does, and that file can't be distributed through server-managed settings. For allow and deny policy, use the `allowedMcpServers` and `deniedMcpServers` keys.